Executing each tool that Claude requests, sending the result back and keeping track of the conversation can be done by hand-written code, an approach called the manual loop. Seven Claude API SDKs (Python, TypeScript, C#, Go, Java, PHP and Ruby) can take that work over through the tool runner, which is in beta. For a developer working in Rust, the manual loop is the way to handle tool use, since the Rust SDK doesn't have a tool runner.